**`organizationPluginsUrl` removed**

`organizationPluginsUrl` was removed from third-party deployments in Claude Desktop v4.23118.0 (2026-11-05), and the removal was marked as a breaking change. Plugins that it had installed no longer loaded, even where the key was still set. Any of those plugins that an organization still needed were to be offered through `allowedPluginMarketplaces`.